**Q: How does Claude for M365 know whose chat history is whose? Is my email address in some key?**

That depends on how you sign in. With a Claude account, the account itself is the identity for chat history, and this includes deployments managed from the Enterprise Admin Console.

Other third-party platform deployments have no Claude account. There the add-in takes the Microsoft Entra ID sign-in already present in Office and derives a one-way hash of the directory object ID. The history key holds nothing about you in readable form. The hash is stable, though: it is the same for you on every device, and the add-in's usage events include it.